**Chat and Cowork unified: what the setting does**

Chat and Cowork unified is the name of the setting that turns on the unified Claude experience for an organization. With it on, Chat and Cowork become a single Claude experience across web, desktop, and mobile. Members open a conversation without first deciding whether the job belongs in chat or in Cowork. The unified experience is generally available for Claude Enterprise organizations, apart from those using zero data retention for Claude Code, the HIPAA-ready configuration, or customer-managed encryption keys.